**When a new output style begins to apply**

The next message you send is the point at which Claude Code switches to a newly chosen output style, even in the middle of a session. You can move between built-in styles like Explanatory and Learning, or to a custom one, within the running session. Output styles are stored instructions that shape Claude's role, tone, and format, and the settings key you edit to switch them is `outputStyle`.